**Q: I'm about to give an AI agent real access to our systems for the first time. What kinds of trouble should I be planning for?**

Anthropic's page for its webinar "How Anthropic secures its agents," scheduled for January 20, 2027, names three things to plan for once an agent has real access: overreach, hijacking and misuse. That list is the starting point for the rest of Anthropic's approach. The company says human approval won't catch all three on its own, so it assumes any single layer of defense can fail and stacks several layers instead of relying on one.